**Worked example: listing scopes for a Zoom meeting tool**

A developer is building a tool that reads and deletes meeting summaries, manages meeting surveys, turns an existing meeting into a template, and maintains tracking fields. To find the OAuth scope for each Zoom API call, the developer consults the granular scopes reference in the partner-built Zoom plugin of anthropics/knowledge-work-plugins, which pairs endpoints with scope strings.

Summaries come first. The reference pairs "Get a meeting or webinar summary" with `meeting:read:summary` and "Delete a meeting or webinar summary" with `meeting:delete:summary`. Both are also listed with `:admin` and with `:master` appended.

Surveys need three scopes, and each has the same two suffixed variants: `meeting:read:survey` to get a meeting survey, `meeting:update:survey` to update it and `meeting:delete:survey` to delete it.

For templates, the developer finds `meeting:read:list_templates` under "List meeting templates" and `meeting:write:template` under "Create a meeting template from an existing meeting". These too are available unsuffixed, with `:admin` or with `:master`.

Tracking fields differ in two ways. Their scopes begin with `tracking_field` instead of `meeting`, and the reference gives only `:admin` and `:master` forms. The `:admin` set for the five endpoints reads:

```
tracking_field:read:tracking_field:admin          get
tracking_field:read:list_tracking_fields:admin    list
tracking_field:write:tracking_field:admin         create
tracking_field:update:tracking_field:admin        update
tracking_field:delete:tracking_field:admin        delete
```

Replacing `:admin` with `:master` on each line gives the other listed set. The developer's finished list has unsuffixed options for the summary, survey and template calls named above, and none for tracking fields.